Comparing an organization's identity provider group to seat tier mappings before and after an SSO update takes two arrays from a single Claude Compliance API activity. The old set of mappings is in `previous_mappings`, and the new set is in `current_mappings`. Code that reads them should allow for each array being absent or null. In the results of `GET /v1/compliance/activities`, this record has the type `org_sso_seat_tier_mappings_updated`.